**Q: I read somewhere that Anthropic keeps Claude Code data for 30 days. Is that true for my Pro plan?**

It depends on one setting. For consumer users on Free, Pro, Max, and Ultra plans, the retention period follows your choice about model improvement:

- If you allow your data to be used for model improvement, the retention period is 5 years, to support model development and safety improvements.
- If you don't allow it, the retention period is 30 days.

So the 30-day figure applies to your Pro account only when you don't allow data use for model improvement. You can change your privacy settings at any time at claude.ai/settings/data-privacy-controls. Transcripts that you share with `/feedback`, `/bug`, or `/share` have their own retention period of 5 years.